**The plugin is current, but its packages never finished installing**

A data engineer's plugin setup was left half done: the plugin itself is on the newest version, yet the install of its dependencies did not complete. He is about to remove and reinstall everything by hand.

Running the update in Claude Code is worth trying first:

```bash
claude plugin update formatter@my-marketplace
```

Even when nothing newer exists, `claude plugin update` can retry an unfinished dependency install inside the plugin's cached copy. The retry runs in some cases and is skipped in others. If it runs and fails, the command prints `Failed to update plugin "formatter@my-marketplace"` along with the reason and exits with code `1`, so a script should not assume that an up-to-date plugin always yields exit `0`.

The retry needs Claude Code v2.1.287 or later. Earlier versions reported the plugin as being at its latest version and made no new install attempt.